**`SKILL.md` and `memory_stores/notes.yaml` in `ant apply`**

`SKILL.md` marks a skill: for `ant apply` (Anthropic CLI, 2.18.0 or later), a skill is a directory that has this file at its root. `memory_stores/notes.yaml` shows the other pattern, in which the whole Managed Agents resource, here a memory store, is a single file. Side by side in a repository they look like this:

```
skills/pr-summary/SKILL.md
memory_stores/notes.yaml
```